**Moving a published listing to a client Anthropic holds**

Every fresh connection to Kwame's language-tutoring connector registers another client on his authorization server, and the list has grown very long. His listing in the Claude directory is already published and uses Dynamic Client Registration (DCR), which causes that behavior.

Anthropic-held client credentials (`oauth_anthropic_creds`) avoid the registration call entirely: Kwame creates one client and Anthropic holds it. They are available only if his listing doesn't use a URL pattern.

On a published listing, switching to them from another sign-in method needs Anthropic. Kwame emails `directory@anthropic.com` with the listing's name and its exact server URLs, and he leaves the client secret out of the email. Once Anthropic confirms, he saves the change in the developer portal, under **Connection & authentication** on the listing's submission detail page.